Emails from Anthropic about new features, tips and offers can be allowed or disallowed for an organization's members through the admin setting "Email updates from Anthropic". Owners and Primary Owners fall outside it, and so does other email like event invitations and account notices. The Compliance API's effective organization settings expose the organization's choice as `email_updates_from_anthropic_enabled`, whose value says nothing about whether an individual member has unsubscribed.